**Setting `CLAUDE_STREAM_FIRST_BYTE_TIMEOUT_MS`**

`CLAUDE_STREAM_FIRST_BYTE_TIMEOUT_MS` limits how long Claude Code (v2.1.307 or later on the developer's machine) waits for response headers on a streaming request's first attempt. It takes a positive whole number of milliseconds, set in a Claude apps gateway policy's `env` block or in a developer's shell. This sets 60 seconds in a shell:

```bash
export CLAUDE_STREAM_FIRST_BYTE_TIMEOUT_MS=60000
```

Keep the value above the gateway's longest time to first byte. Otherwise Claude Code can abort and re-send healthy requests whose headers take longer.